**`budget_tokens` worked on Opus 4.6, now a 400 on Opus 4.7**

*Same Claude API request, only the model changed. Why the error?*

The parameter was removed. `budget_tokens`, which sets a token budget for extended thinking, no longer exists on Fable / Mythos 5/5.1/5.2, Opus 4.7 and later, and Sonnet 5 and later. Sending it to any of these models returns a 400. Your request got through earlier because Opus 4.6, like Sonnet 4.6, only deprecates `budget_tokens` and has not removed it.

Replace the budget with adaptive thinking, shown here as a request field in the TypeScript SDK:

```typescript
thinking: { type: "adaptive" }
```

Adaptive thinking is also the recommended setting on Opus 4.6 and Sonnet 4.6, so code still targeting those two can switch too.